**Q: I inherited a repo that calls Claude "through Google". How can I tell from the code which service it actually hits?**

Look at the SDK client name and the request host. Google Cloud has two Claude offerings: Claude Models on Google Cloud (Anthropic managed), which Anthropic operates, and Vertex AI, which Google operates.

For the Anthropic-managed offering, the client's name contains `GoogleCloud`, as in `AnthropicGoogleCloud`. In Go the name is lowercase, `googlecloud`. Requests go to `claude.googleapis.com`.

For Vertex AI, the client's name contains `Vertex`, as in `AnthropicVertex`, or `vertex` in Go. The host contains `aiplatform`, for example `aiplatform.googleapis.com`.

Searching the repository for `GoogleCloud`, `googlecloud`, `Vertex`, `vertex`, `claude.googleapis.com` and `aiplatform` covers both checks.